A developer at a museum is building a research assistant for curators with the Claude TypeScript Agent SDK. She wants a sidebar that shows the documents the agent can reach through its connected MCP (Model Context Protocol) servers. At the moment she keeps that list by hand in a JSON file, and it goes stale.

The tool named `ListMcpResourcesTool` reports the MCP resources that are available, so her sidebar can be built from its result. The output is a plain array:

```typescript
type ListMcpResourcesOutput = Array<{
  uri: string;
  name: string;
  mimeType?: string;
  description?: string;
  server: string;
}>;
```

Every entry carries the strings `uri`, `name` and `server`, so she can label each row with `name` and group rows by `server`. `mimeType` and `description` are optional, and her rendering code needs a fallback for entries that lack them.